Some work with Claude stretches over many conversations, depends on a body of background documents, or involves a team collaborating. Those three needs (context that lasts over the long term, a home for reference materials, and collaboration among teammates) point to one feature of the Claude apps: a project. A project holds the materials Claude needs in order to understand the work, and its knowledge is available in all of the chats started inside it.